**I assumed the increase-request list was a complete, oldest-first log that I could use as an audit trail for our Claude Enterprise org. Is it?**

Neither assumption holds. `GET /v1/organizations/spend_limit_increase_requests` in the Spend Limits API returns the most recent requests first, and it excludes every request whose requester is no longer a member of the organization, so people who left drop out of the results.

Two filters narrow the list: `status[]`, which takes `pending`, `approved`, or `denied`, and `actor_ids[]`, which selects requesters. Repeat a bracketed parameter once per value. Resolved requests only would be:

```text
status[]=approved&status[]=denied
```

Keep the filters unchanged while paging, because reusing a cursor with different filters returns a 400. The endpoint needs an Enterprise Admin API key with the `read:spend_limits` scope.